A recipe chatbot trims its stored history by filtering out blocks that users never see. After that change, the Claude API answers with a 400 `invalid_request_error`:

```text
messages.{i}.content.{j}: `thinking` or `redacted_thinking` blocks in the latest assistant message cannot be modified. These blocks must remain as they were in the original response.
```

The developer inspects the newest assistant turn and finds nothing wrong. The word `latest` misled him, since the altered block can sit in any assistant turn of the conversation.

Thinking blocks hold Claude's reasoning. This error appears when one of them was edited, moved to a different position, or dropped from a run of blocks. His filter had removed a `redacted_thinking` block from such a run several turns earlier. The fix is to return every assistant turn exactly as it was received, with `redacted_thinking` blocks included.